**I saw Deepcalc listed in the Claude marketplace. If I use it to edit a spreadsheet, do the changes go straight in, or do I get to look at them first?**

The changes wait for you. Deepcalc is a plugin in the Claude marketplace for reading, checking and changing spreadsheets in Deepcalc, and its listing states that "every change waits on a branch for the person." An edit made through the plugin is therefore held on a branch, and that applies to every change, with no exceptions listed. The plugin is made by system operator, and the marketplace marks it as Anthropic verified.